After pasting one command into Azure Cloud Shell, a hospital-supply company's cloud engineer sees two IDs printed and is about to close his ticket for connecting Claude to Microsoft 365. He wonders whether anything is left.

The command comes from **Create the Microsoft Entra app with a command**, the one-step registration for the local Microsoft 365 connector in Claude Desktop on 3P. It does three things: it registers the Entra app, approves the app's permissions for everyone in the organization, and prints the tenant ID and the client ID.

One task is not covered. He must still apply the tenant Conditional Access policy against device-code phishing himself. That policy blocks the device-code authentication flow and is scoped to All resources, not to the new registration. The client ID also has to go into the connector's **Client ID** field before the configuration is deployed.